A slow tool is a risk when Claude's script is waiting on it, since the wait ends with a `TimeoutError` after roughly 4 minutes without a result. Splitting a lengthy operation into smaller pieces is one way to stay inside that window. Putting a time limit on the execution of the tool in your application is the other. Both measures prevent timeouts in the Claude API's programmatic tool calling, the feature that invokes tools from code using code execution version `code_execution_20260120` or newer.